`tres-rollup-rules` powers Step 8, Rollup Rules, the last step of the `tres-onboarding` skill in the TRES Finance plugin for Claude Code. It helps the user identify wallets with high transaction volume and create daily or monthly rollup rules. These rules consolidate small sub-transactions, such as gas fees and staking rewards, into cleaner aggregated entries. The step is skipped if no wallets need rollup rules.